Imagine two C# methods sharing one streamed Claude API call: the first prints the text, and the second wants the usage figures. If each of them goes over the stream, the API receives two requests, because nothing from the first pass is replayed. This is how streams from `client.Messages.CreateStreaming(parameters)` behave in the C# SDK. A single pass is the rule, and its outcome is what gets shared. When no individual events are needed, that pass can be:

```csharp
Message message = await client.Messages.CreateStreaming(parameters).Aggregate();
```

Both methods can then work from `message`.